**Yarn and Bun configuration files in the Claude Code HIPAA settings example**

`~/.yarnrc`, `~/.yarnrc.yml` and `~/.bunfig.toml` are the Yarn and Bun configuration files, and the HIPAA settings example in the anthropics/claude-code GitHub repository leaves them unhidden as shipped. The reason is that Yarn and Bun can't start when these files are hidden. The example advises keeping registry tokens in the hidden variables instead, and checking that no token sits in those files on the organization's computers.